In the partner-built Zoom plugin for Claude, the probe-sdk skill is a reference for the Zoom Probe SDK and is marked as not user-invocable. Its frontmatter, the metadata block at the top of `SKILL.md`, includes these lines:

```yaml
name: probe-sdk
user-invocable: false
```

The skill is meant to be used after routing to a preflight workflow. It applies when testing browser compatibility, media permissions, audio or video diagnostics, and network readiness before users join.